**Finding an old discussion**

Marcus, a mobile developer, recalls that his team once worked through a login timeout with Claude in their Slack channel. He types an exact error string and asks Claude to find every conversation that ever contained it.

Claude Tag can read past sessions in a channel, but it can't full-text search across them. When asked to look back, it lists the earlier sessions in that channel and reads their transcripts. A request works better when it names a timeframe or a topic, so Marcus rephrases:

```text
@Claude look back at our sessions from last month about the login timeout and summarize what we decided.
```

The month and the subject tell Claude which earlier sessions to read. If the decision should be kept from now on, Marcus can tell Claude explicitly to remember it for the channel.